**Q: Our finance department pays large vendors by invoice, and we're coming on as an enterprise customer of the Claude API. I was under the impression that Anthropic only takes cards. Does that leave us stuck?**

Cards aren't the only option. Enterprise customers of the Claude API can arrange invoicing, as well as other payment methods beyond credit cards. All payments are in USD.

The card option you heard about describes standard accounts, which accept major credit cards and manage them on the Billing page of the Claude Console (`platform.claude.com/spending/billing`). To discuss enterprise pricing options, which include custom terms, volume discounts, custom rate limits, and dedicated support, email sales@anthropic.com.